**One injection mechanism or several?**

*My Claude Managed Agents session uses an MCP server, an attached GitHub repo and a CLI that reads an env var. Do all three get their secrets the same way?*

All three get them after the request leaves the sandbox, but along separate paths:

- **MCP tool calls** go through an Anthropic-side proxy, which fetches the credential from the vault and adds it to the outbound request.
- **Git operations on attached GitHub repositories**, meaning `git pull`, `git push` and GitHub REST calls, go through a git proxy that injects the `authorization_token` of the `github_repository` resource.
- **Environment-variable credentials** show up in the sandbox as an opaque placeholder. The real value replaces it at egress, in headers and body, only on requests to the credential's allowed hosts. Self-hosted sandboxes don't yet support this credential type.